On Monday morning, the team behind a code-review bot discovers that its GKE cluster has upgraded to 1.37.2-gke.1325000. The bot runs on self-hosted Claude Managed Agents, and the team hadn't finished moving its sandboxes from the Agent Sandbox `v1alpha1` API to `v1beta1`. They don't know which repair applies.

One command decides it, by listing the API versions that the cluster serves:

```bash
kubectl api-versions | grep agents.x-k8s.io
```

When the output shows both `v1alpha1` and `v1beta1`, the repair is to fix the stored versions recorded for the Agent Sandbox resource types. When the output shows `v1beta1` alone, the work differs by environment. Any environment whose install still uses `v1alpha1` needs its sandbox chart reinstalled. The remaining environments need only their owner references updated to `agents.x-k8s.io/v1beta1`. In either case, check the migration afterward.